A person has to decide explicitly before Anthropic keeps a record under its own encryption instead of the customer's key, except where CSAM screening is involved. In those human-reviewed cases, the handling of the record follows Anthropic's retention policy for commercial data. These rules govern limited preservation for customers that use customer-managed encryption keys (CMEK).